Two MCP servers at a veterinary clinic chain share one host: scheduling lives under `/tools`, and an unrelated experiment lives under `/tools-lab`. The developer wants the OAuth login server to be tied to scheduling only.

On a self-hosted Claude Managed Agents server, this is expressed in `agent_identity.wag.authorization_servers`, the file-only list of OAuth authorization servers that issue agents' access tokens. Every entry has two required fields. `issuer` is the issuer URL exactly as it appears in the authorization server's metadata. `urls` holds the URL prefixes of the MCP servers that this authorization server protects.

A prefix compares whole path segments, and the scheme, host and port must be the same. So `https://mcp.example.com/tools` covers paths under `/tools` but not `/tools-lab`, and not the same path on another port. Writing `https://mcp.example.com` with no path would cover every path, the experiment included.